A developer building a Ruby travel-planning bot wants to look at Claude's first reply, add a question about a second city, then let the rest run unattended. The Ruby SDK's tool runner, a beta helper that executes Claude's tool calls and manages the conversation, allows this stepping. `next_message` advances one turn, and the assistant message and tool result are already in `runner.params[:messages]` when it returns.

```ruby
# GetWeather is the app's tool class
runner = client.beta.messages.tool_runner(
  model: Anthropic::Model::CLAUDE_OPUS_5_6,
  max_tokens: 1024,
  max_iterations: 10,
  tools: [GetWeather.new],
  messages: [{role: "user", content: "What's the weather in San Francisco?"}]
)

message = runner.next_message
puts message.content

runner.feed_messages({role: "user", content: "Also check Boston."})
runner.params.update(max_tokens: 2048)
runner.run_until_finished
```

`feed_messages` takes a splat, so messages are passed as separate arguments rather than as an array. `runner.params.update` changes request parameters in place, and `run_until_finished` completes the loop.